Two odd reports reach the operator of a bug-triage agent in one week. On Tuesday a session died with an error, and its working files were gone minutes later. On Friday the server was down, and disks from removed sessions stayed put.

Both match how self-hosted Claude Managed Agents on Kubernetes handles a session's `/workspace` volume. The dispatcher, which polls the server for work and assigns sandbox pods, frees a volume after archiving and after two other events:

- An error ends the session: the volume is usually deleted within about 5 minutes.
- Someone deletes the session: the volume is usually freed within 20 minutes.

Friday's backlog has its own explanation. The dispatcher frees nothing while it can't reach the server, or while the server refuses its environment key. When volumes stop disappearing, check connectivity to the server and whether that key is still accepted.